**Welcome note to a new Owner: your first Inference hooks setup**

Congratulations on the Owner role in our Claude Enterprise organization. It gives you the `organization:manage` permission in claude.ai, which Primary owners also hold and Admins do not. That permission lets you configure Inference hooks, the feature that holds prompts and tool calls, by default, until our AI security server returns an allow or deny verdict.

Before you click anything, get the server's address from the security team. It has to be an `https://` URL on port 443 that accepts verdict requests, sits on a publicly routable host, and is reachable without redirects. Have a secure place ready for a secret as well.

You won't find Inference hooks as an entry of its own in the settings nav. Open **Organization settings**, go to **Data and privacy**, and turn on **Allow for your organization** in the **Inference hooks** section. This can't start inspection by itself, since the switch forces **Enforce verdicts** off each time it's turned on. The same rule means inspection stays off after any later re-allow until you turn enforcement back on.

On the unlocked page, **Data and privacy / Inference hooks**, expect a warning that prompts aren't being inspected yet and a **Requires endpoint** badge on **Enforce verdicts**. Both are normal until an endpoint is saved. Click **Configure**; the **Set up endpoint** dialog box wants only the **Endpoint URL** and takes nothing but `https://`. Custom headers and failure handling come afterward.

That first save generates the webhook signing secret and reveals it once. Copy it before you click **Next**, because it can be rotated later but never retrieved. Pass it to the security team before testing: the server verifies the signature on every request with it, the connection test included.